**Reviewing a PR: `subject_prefix` ends in `role/*`**

*A pull request sets our Claude federation rule's `subject_prefix` to `arn:aws:iam::123456789012:role/*`. Only one worker role calls the Claude API. Approve it?*

Ask for a change. A Workload Identity Federation rule for AWS STS tokens should be as specific as the workload allows, and with a single worker that means matching its exact IAM role ARN:

```json
"subject_prefix": "arn:aws:iam::123456789012:role/inference-worker"
```

The broader form, `arn:aws:iam::123456789012:role/*`, is allowed, but it fits only one situation: when multiple IAM roles should map to the same Anthropic service account. Your setup has one role, so swap in that role's real name and keep the match narrow.